# Service Accounts in the Claude API's Organization Endpoints

The Claude API's Organization endpoints sit under `/v1/organizations`, and one group of them manages service accounts. Each service account is addressed by its `service_account_id`.

## Credential

Every service account endpoint requires an OAuth access token with the `org:admin` scope. Admin API keys are not accepted. The token can come from a workload identity federation (WIF) rule or from this command:

```
ant auth login --scope org:admin
```

Anthropic's guide "Manage WIF with the Admin API" is the reference for this requirement.

## Operations on the account

Reading and changing a service account share one path, and the HTTP method tells them apart. Archiving adds an `/archive` suffix.

```
GET  /v1/organizations/service_accounts/{service_account_id}
POST /v1/organizations/service_accounts/{service_account_id}
POST /v1/organizations/service_accounts/{service_account_id}/archive
```

In order, these are Get Service Account, Update Service Account and Archive Service Account.

## Operations on its workspaces

A `workspaces` collection nested under the account holds three more endpoints:

```
POST   /v1/organizations/service_accounts/{service_account_id}/workspaces
GET    /v1/organizations/service_accounts/{service_account_id}/workspaces
DELETE /v1/organizations/service_accounts/{service_account_id}/workspaces/{workspace_id}
```

The `POST` request is Add Workspace To Service Account. The `GET` request is List Workspaces For Service Account. The `DELETE` request is Remove Workspace From Service Account, and it is the only one of the three whose path also carries a `workspace_id`, which identifies the workspace to remove.

All six endpoints shown here have the same rule: an `org:admin`-scoped OAuth access token is required, even for the two `GET` requests, and an Admin API key cannot stand in for it.